**Q: I got JSON back from Claude's `usage_report/messages` and took the first result of each day as that day's total. Is that right?**

Not reliably. In a Messages Usage API response (part of the Usage & Cost Admin API), `data` is a list of buckets, meaning fixed intervals of aggregated usage. Each bucket has a `starting_at` timestamp and a `results` list. A bucket's total comes from summing the metric over every entry in `results`, not from reading one entry.

In Python, with `response` as the parsed JSON:

```python
for bucket in response["data"]:
    date = bucket["starting_at"][:10]
    bucket_uncached = bucket_output = 0
    for result in bucket["results"]:
        bucket_uncached += result.get("uncached_input_tokens", 0)
        bucket_output += result.get("output_tokens", 0)
```

The slice `[:10]` keeps the date portion of the timestamp.